Six document tools, six template tools, and two file tools add up to 14, which is the full tool count on the Claude marketplace listing for SignWell's Model Context Protocol (MCP) server. Documents and templates get equal coverage at six tools apiece, while files are the smallest group. The SignWell server, per its listing on claude.com, orchestrates the creating, sending, tracking, and managing of e-signature documents and templates.